Continuous authorization with real-time policy evaluation is the permission model at Advanced, the highest tier in Anthropic's guide "Zero Trust for AI agents". Authorization is evaluated at each action instead of at session start. Threat intelligence and behavioral analytics are integrated into the decisions, and access is revoked immediately when risk indicators change. As a result, the guide says, a compromised agent can have its credentials revoked the moment it fails a challenge.